During a code review, Kenji reads a teammate's reporting script that sorts the roles of their Anthropic organization into two lists. Roles that Anthropic provides go in the first list, and everything left over is labeled as the company's own. He flags the second rule.

The script's input comes from the `anthropic_rbac_role` data source in the Anthropic Terraform provider, which is in public beta. Its read-only `source` attribute tells whether an RBAC (role-based access control) Role is built-in or custom, through the nested attributes `source.built_in` and `source.custom`. The schema warns that more values of `type` may be added, so a role that is not `built_in` should not be treated as `custom`. Kenji asks his teammate to test for each of the two kinds explicitly and to put any role matching neither into a third list.